Elena, a project coordinator, opens Claude for iOS on Monday and finds "Not available in this app" where her work chat used to be. She assumes her account is broken and files a ticket.

The message comes from the Mobile app restriction setting, which owners on Team and Enterprise plans use to block work accounts in Claude Mobile apps. It replaces the chat when a blocked user opens the organization in a blocked app, though Claude Duet may word it differently. Elena remains signed in, and her personal account and any other organizations still work on the phone.

She had no warning because Claude doesn't notify users ahead of time. Whoever turns on a restriction should announce it to staff first.